Answering an individual's request about personal data begins with collecting everything held on that person across systems and then applying exemptions, with the basis written down. The reply either grants the request or explains why all or part of it cannot be met, and any full or partial denial cites its specific legal basis. The requester is told of the right to complain to the supervisory authority. Finally, the response is documented and records of both request and response are kept. These six steps come from the compliance-check skill in Anthropic's Legal Productivity Plugin.